An engineer on an event-planning product picks up a ticket: write code that reports which of the customers using Claude through the product qualify to have no data retained. He has heard that Claude Code can help, yet the command is missing on his machine, where telemetry is switched off.

The command is a subcommand of the `claude-api` Agent Skill. It helps write code that checks which end customers are eligible for zero data retention (ZDR):

```text
/claude-api customer-zdr-eligibility
```

It needs the latest version of Claude Code. It isn't available when Claude Code runs through a cloud platform, when it runs through a Claude apps gateway, or when telemetry is off. His telemetry setting alone is enough to rule it out. To use it, he needs the latest Claude Code with telemetry on, running through neither a cloud platform nor a gateway.